**Q:** I only care about two of our projects, and one of them was upgraded. How do I narrow a cost report to those?

**A:** Send one `claude_project_ids[]` entry per ID. In the Usage and Cost Analytics API, this filter restricts a usage or cost report to the projects that you name. It belongs to the project reporting beta (header `analytics-usage-cost-2026-08-24`). A handy place to get IDs is the `claude_project_id` field of a report row, which you get for each project by grouping with `group_by[]=claude_project_id`.

The upgraded project needs extra care: add an entry for each of its IDs, not just one. Repeat the parameter as often as needed:

```
claude_project_ids[]=claude_proj_...&claude_project_ids[]=claude_proj_...
```